**Scripts behind async tools: hidden code, visible calls**

Async tools in Claude Managed Agents work through scripts. The agent writes a script that calls its tools, and Anthropic's servers execute it. A client never receives the script, because no event shows one. What it does receive is the usual set of events for each call that runs, such as `agent.custom_tool_use` for a custom tool. A session behaves this way only if it was created with `async_tools` set to `{"type": "enabled"}`.